`agent_ids` is an optional array of strings on `ccr_role_channel_assignment_updated`, the Compliance API activity (`GET /v1/compliance/activities`) that records an owner or admin writing the list of Slack channels an RBAC role's holders may configure for Claude in Slack. The array lists the channel-silo agents assigned after the write, with IDs of the form `cagt_...`. It holds at most 100 entries, so its length can understate the assignment. The uncapped total is in `channel_count`.